**OAuth bootstrap in a greenfield trial of Claude Gateway on Cloud Run**

The OAuth bootstrap of the Claude Gateway Terraform module for Cloud Run is completed from inside the VPC when the deployment is a greenfield trial that lacks private-access networking (the Private Service Connect endpoint, private DNS zone for `run.app` and on-prem routing). The service has no public URL by default. The module's README suggests one method as an example: a browser proxied through a VM in the VPC, using an SSH SOCKS tunnel over IAP.